The second grep pass, a repeat of the searches for old 0.x patterns over the upgraded code, is part of verifying a move to the `anthropic` Python SDK 1.x. Each match that is still present must come with a reason, recorded in the upgrade report. Typical reasons are `httpx` used for something unrelated to the SDK, a `Raw*` name, or `output_format=Model` on a helper, as here:

```python
client.beta.messages.parse(..., output_format=Order)
```